**Can I save the result and the HTTP trace of an `ant` command as two separate files?**

*For a CI job I'd like one artifact with the model list and another with the debug details. I expected to need a script that splits the output.*

Shell redirection is enough, because the two never share a stream. The `ant` CLI writes the `--debug` trace, the HTTP request and response with API keys redacted, to stderr. Standard output holds none of it. Redirect each stream to its own file:

```bash
ant --debug models list --format json > models.json 2> trace.txt
```

Here `2>` collects stderr, so `trace.txt` receives the trace. A job that records only standard output will have no trace at all.